**Q: I want Claude Sonnet 5.5 to answer without thinking. Sending `thinking: {type: "disabled"}` just errors out. Is there really no off switch?**

There is one, under a different name. Claude Sonnet 5.5 runs adaptive thinking by default and returns a 400 for `thinking: {type: "disabled"}`. To turn thinking off on this model, send the `between_tools` type:

```json
{"thinking": {"type": "between_tools"}}
```

This works at effort `high` or below, and `high` is the default effort on Claude Sonnet 5.5. The setting doesn't carry forward to the next model: on Claude Sonnet 5.6, thinking can't be turned off and `between_tools` itself returns a 400.